Rejoining a Zoom Contact Center video session on iOS starts from a URL that opens the app. In the examples of the partner-built Zoom plugin, from Anthropic's knowledge-work-plugins repository, that URL is forwarded to the root view controller, and the `Bool` it produces becomes the method's return value:

```swift
func application(_ app: UIApplication, open url: URL, options: [UIApplication.OpenURLOptionsKey: Any] = [:]) -> Bool {
    return rootVC.handleRejoinVideoOpenURL(url)
}
```

The forwarding call is `rootVC.handleRejoinVideoOpenURL(url)`, and the example is titled Rejoin Pattern.